**Q: Our app gets its web data from Tavily, and we're considering a switch to Parallel. Can the Parallel plugin for Claude help with the move, and is the app supposed to behave the same afterward?**

The Parallel plugin in the Claude marketplace includes a skill for this, called `migrate-to-parallel`. Its description says it migrates web-data integrations from four providers: Exa, Tavily, Perplexity, or Firecrawl. Tavily is on that list, so your case is covered.

Two points in the description bear on your second question. The skill is meant to migrate the integration completely, to whichever Parallel products are appropriate, and to do so while preserving application behavior. The description says to use it when replacing these providers' SDKs.